After switching a screenplay feedback tool from Claude Sonnet 5 to Claude Sonnet 5.6, its developer notices that follow-up questions about the same script got cheaper, although both models list $2 per million input tokens.

The tool uses prompt caching on the Claude API, and the price of a cache hit (a request retrieving stored prompt content) varies by model:

| Model | Multiplier on base input | Price per million tokens |
| --- | --- | --- |
| Claude Fable 5.2, Mythos 5.2 | 0.025x | $0.20 |
| Claude Fable 5.1, Mythos 5.1 | 0.025x | $0.25 |
| Claude Opus 5.6, Opus 5.5 | 0.05x | $0.20 |
| Claude Sonnet 5.6, Sonnet 5.5 | 0.05x | $0.10 |
| All other models | 0.1x | depends on base input |

Claude Sonnet 5 falls under "all other models", so its hits cost $0.20. On Claude Sonnet 5.6 they cost $0.10, half as much.